A school-newsletter generator has two files with networking code. One only configures the Claude client; the other does that and also pulls events from a calendar service. The developer wants the smallest diff that gets both onto the `anthropic` Python SDK 1.x, where HTTP objects passed to the SDK must come from `httpx2`, the API-compatible fork of `httpx`.

For the first file, which uses `httpx` only for the SDK, aliasing the import is the entire change:

```python
import httpx2 as httpx
from anthropic import Anthropic, DefaultHttpxClient

client = Anthropic(
    timeout=httpx.Timeout(60.0, connect=5.0),
    http_client=DefaultHttpxClient(proxy="http://proxy.example", transport=httpx.HTTPTransport(retries=1)),
)
```

The second file talks to another service with `httpx`, so it imports both libraries. Only the SDK-bound objects switch, for example to `httpx2.Timeout(60.0, connect=5.0)`, while the calendar calls keep using `httpx`.